When Qt5 symlinks are missing from a Zoom Video SDK project on Linux, the remedy is to repeat the loop that creates them during setup. Run in `lib/zoom_video_sdk`, it links each `libQt5*.so.5` file to a name with `.5` removed:

```bash
for lib in libQt5*.so.5; do
    ln -sf $lib ${lib%.5}
done
```

Afterwards `ls -la libQt5*.so` verifies the result, which includes links like `libQt5Core.so -> libQt5Core.so.5` and `libQt5Gui.so -> libQt5Gui.so.5`. The procedure is step three, "Create Symlinks", in the Qt5 dependencies guide of the Zoom plugin in Anthropic's knowledge-work-plugins repository.